**We already have a route that receives GitHub push events. What has to change so that each push starts a Managed Agents session? Does it need Anthropic's signing scheme?**

Keep the route as it is and add a call to `sessions.create()` inside the handler. A webhook from a third party such as GitHub to your server is ordinary application code on your side, and Anthropic defines no wire format for it.

The signing scheme you're thinking of belongs to a different feature. Managed Agents webhooks are the HMAC-signed notifications that Anthropic sends to you about session and vault state, verified with the SDK's `client.beta.webhooks.unwrap()`. They travel from Anthropic to your endpoint and don't cover the inbound GitHub request that triggers your session.